`reply.parsed_output` is a field, and `?` unwraps it to reach the typed value. It is present on the reply from a `parse::<Order>()` call in the Anthropic Rust SDK (beta, with the `schemars` Cargo feature), which requests structured outputs from the Claude API. The `Order` struct derives `serde::Deserialize` and `schemars::JsonSchema`, and its two fields can be destructured directly.

```rust
#[derive(serde::Deserialize, schemars::JsonSchema)]
struct Order {
    product: String,
    /// Unit price in dollars
    price: f64,
}
```

```rust
let reply = client.messages().parse::<Order>(params).await?;
let Order { product, price } = reply.parsed_output?;
```